**Controlling the cost of a commerce agent: figures and what they mean**

Anthropic's "A guide to the anatomy of effective commerce agents," published September 2, 2026, approaches cost through prompt caching and through measured model selection.

| Item | The guide's figure or advice |
|---|---|
| Largest cost-reduction candidate | Prompt caching |
| Cache-write premium | Roughly 1.25x |
| When a cached prefix pays for itself | On its second use |
| Expiration for high-volume customer-facing apps | The cheapest, default 5-minute expiration can reach very high cache levels |
| Hit rate in the best deployments the authors had seen | 90–99% |
| Speed of cached reads, in the authors' experience | Around 1.5 to 2x faster at ~100k tokens, scaling relatively linearly |
| Unit for comparing model cost | Cost per completed task |

The 90–99% range serves as a target, and the authors advise designing for it from the start.

Cost per completed task is the recommended unit because the price of one model call can mislead. A model with cheaper calls may need more turns or fail more often, and in that case it is not cheaper.

Model size and the effort setting both trade intelligence against latency and cost, so the guide has teams test them together. Before testing, a team sets its cost budget, its p50 and p99 latency budgets, its quality metrics (task completion, answer relevance, grounded accuracy) and a minimum eval score. It then runs the whole eval suite on every candidate model and effort level, weighting the outcome by the real query mix if it has production traffic. When the result is close and the cost fits the team's per-task economics and latency, the authors recommend the more intelligent option, on the grounds that quality is what drives adoption and retention.